Heart, thyroid, liver and kidneys are among the areas covered by one lab testing service that has an entry on the Claude marketplace. Its tests are also said to cover hormones, toxins, nutrients, inflammation, autoimmunity and immunity, and the list ends with "and more," so other areas go unnamed. The service is Function, and this account of its test coverage comes from the Function Health marketplace listing.